The pairing of Claude Opus 5.5 as orchestrator (at `high` effort) and Claude Sonnet 5.5 as subagent (at its default effort) averaged F1 0.831 for $139 USD per run on Anthropic's internal defect-search benchmark, using Claude Managed Agents multiagent orchestration. Against Claude Opus 5.5 alone at `medium`, it was about even, 0.4 points ahead with a 95% interval spanning zero, and 31% cheaper. Against Claude Opus 5.5 alone at `high`, it trailed by 1.9 points and cost 41% less. It led Claude Sonnet 5.5 alone by 7.1 points.